Hannah, a site reliability engineer, wants to ship small scripts with her Claude Code plugin. Before she ports the real ones, she wants a quick test proving that Claude can run something bundled with it.

Plugin executables go in the `bin/` directory at the plugin root, which is on the Bash tool's `PATH` while the plugin is enabled. She saves this as `bin/hello-plugin`:

```bash
#!/bin/bash
echo "hello from my-plugin"
```

Next she makes it executable:

```bash
chmod +x bin/hello-plugin
```

Then she loads the plugin, by running `/reload-plugins` in a running session or starting a new one. When she asks Claude to run `hello-plugin`, the Bash tool result shows the script's output, `hello from my-plugin`. One limit applies: claude.ai and Cowork don't install a plugin that has a top-level `bin/` directory.